# Launch Checklist: Is a Claude Ticket Routing Prompt Ready for Production?

Run through these items before a Claude classification prompt starts assigning real support tickets. Code follows Anthropic's Python SDK example, where the *intent* is the category Claude assigns to a ticket.

**1. Success criteria and thresholds are already written down.** Readiness is judged against targets established earlier. Example thresholds are 95 percent accuracy out of 100 tests and a 50 percent average reduction in cost per classification from the current routing method.

**2. Test cases exist.** Each pairs a ticket's text with its actual intent.

**3. The prompt runs in a test production setting.** Its quality is hard to know without deploying it there and running evaluations.

**4. The metrics fit the team.** Anthropic's example measures accuracy and cost per classification. Add other axes if other factors are important to you.

**5. The classifier has been adapted for evaluation.** Two changes are needed: a comparison of predicted and actual intent, and a return value that includes token usage.

```python
def classify_support_request(ticket_contents, actual_intent):
    ...
    usage = message.usage
    ...
    correct = actual_intent.strip() == intent.strip()
    return summary, intent, correct, usage
```

The `correct` values supply accuracy. The input and output token counts in `usage` supply cost.

**6. Test labels are spelled like the prompt's valid intents.** The check is an exact string match once leading and trailing whitespace is trimmed. A test case labeled `Tracking` fails against a prediction of `Order Tracking`.

**7. Time is reserved for another round.** Prompts often need testing and optimization before they are production ready.